A new hire works in a Claude Code session whose environment was prepared for her by someone else. When she asks it to publish an artifact, she gets `Artifacts need a claude.ai login`, with wording that says the credential is injected by the session's host environment. She spends ten minutes looking for a setting to swap it out.

The search won't succeed. When the message says the host environment injects the credential, it can't be changed in that session. Claude Code refuses an artifact publish or read whenever the session has no claude.ai login it can use for artifacts, so the session she is in will keep refusing.

Her way forward is to start a session that is signed in to claude.ai and publish the artifact from there.